**Where does `"url"` go, and where does `"image"` go?**

Someone building an image block for the Claude Messages API has two labels to place. One label says that the content is a picture, and the other says how the picture is delivered. They sit at different depths under the same key name:

```python
{"type": "image", "source": {"type": "url", "url": "..."}}
```

In this Python dictionary, the picture label `"image"` is the value of the outer key, which is the content block's `type`. The delivery label `"url"` is one level down, as the `type` of the `source` object. A base64-encoded image puts `"base64"` in that inner position.